**Q: I scale screenshots down before returning them, and now clicks land in the wrong spot. What coordinate space am I getting, especially after a zoom?**

With the beta `computer_toolset_20260801` in the Anthropic Python SDK, every coordinate the model sends is in pixels of the full screenshot. It is never in display pixels, and it is never relative to a `zoom` image, even right after a zoom. Conversion belongs to your driver, the `BetaAbstractComputerToolset20260801` subclass, which has three jobs:

- Scale incoming coordinates, such as `input.coordinate` in `left_click`, to display pixels.
- Report `cursor_position` back in screenshot pixels, rounded to `int`.
- Keep the capture size fixed for the session.

If the screenshot is half the display's width and height, `[640, 360]` maps to display pixel `[1280, 720]`.